**A dispatcher loop finishes before the session does**

In a dispatcher design for self-hosted Claude Managed Agents (beta), the polling loop only launches a sandbox for a work item and then moves to the next one, so the loop body ends while the session's work continues elsewhere. The stop signal must come from the worker in the sandbox once that work ends. Running `ant beta:worker run` there, or calling `handle_item()` (TypeScript: `handleItem()`; Go: `HandleItem()`), meets the requirement. To keep the SDK work poller from posting its default stop, set `auto_stop` to `False` in Python, `autoStop` to `false` in TypeScript, or `AutoStop` to `param.NewOpt(false)` in Go.